**Worked example: from offer price to funding in the merger-model skill**

This example follows Steps 2 and 3 of the merger-model skill from the investment-banking plugin in Anthropic's anthropics/financial-services repository. All figures are hypothetical.

The deal terms gathered in Step 1 feed both steps. They cover the offer price per share (or premium to current), the split between % cash and % stock, new debt raised for the cash portion, expected revenue and cost synergies with phase-in timing, transaction fees, financing costs and the expected close date.

Suppose a public target trades at $40 with 100 million shares, and the offer is $50. The purchase price analysis then reads:

| Item | Value |
|---|---|
| Offer price per share | $50 |
| Premium to current | 25% |
| Equity value | $5,000M |
| Plus: net debt assumed | $1,000M |
| Enterprise value | $6,000M |

Two more rows close the table: implied EV/EBITDA (enterprise value over earnings before interest, taxes, depreciation and amortization) and implied P/E (price over earnings).

Step 3 sets out a sources and uses table showing where the money comes from and where it goes. Sources are new debt, cash on hand and new equity issued. Uses are the equity purchase price, which is $5,000M here, refinancing of target debt, transaction fees and financing fees. Each side carries its own total.

If part of the consideration is stock, the skill instructs Claude to base the exchange ratio, the number of acquirer shares given per target share, on the acquirer's current share price, and to note the dilution caused by the new shares.